Three Kubernetes objects in the `mcp-tunnel` namespace give you a throwaway upstream for trying Anthropic's MCP tunnel Helm chart, a research preview on Claude Platform. A ConfigMap, `hello-mcp-src`, stores the Python file `hello_server.py`; a Deployment installs `mcp` and runs that file; a Service listens on port 9000. Using them is optional, and the tunnel route for them is `echo: http://hello-mcp:9000`. The Deployment and Service share the name `hello-mcp`.

```yaml
containers:
  - name: hello-mcp
    image: python:3.13-slim
    command: ["sh", "-c", "pip install --quiet mcp && python /app/hello_server.py"]
```